Dana, an in-house M&A lawyer, has finished listing the target's important contracts for a sale and now needs to know which counterparties must agree before closing. She wonders whether to add a column for that to the list the buyer will receive.

The material-contract-schedule skill in the corporate-legal plugin (GitHub repository anthropics/claude-for-legal) keeps the two apart. The skill builds the disclosure schedule of Material Contracts that the purchase agreement's rep refers to. Step 5 of its workflow then tells Claude to build a consent tracking overlay, which records which of the scheduled contracts require consent. The overlay is an internal document, and the skill says it is tracked separately, "not in the schedule itself." Dana ends up with two documents: the disclosure schedule that goes out with the deal, and an internal overlay that her own team works from.